**Claude Code in Slack**

Claude Code in Slack gives an engineering team an agent that works from the team's Slack channels. Claude Academy's course "Building effective human-agent teams" lists its documentation among the resources for going deeper after the getting-started checklist, and marks it as intended for engineering teams. That checklist begins with picking one collaboration space, three to five people and one agent.